An administrator in Claude for Government who wants to know whether a plugin is able to execute code on members' machines can check in two places in the admin portal. Before adding the plugin, the upload preview flags it. After adding it, the same flag remains on that plugin's row on the **Plugins** card. Hooks, such as a command that runs when a session starts, and MCP servers are examples of how a plugin can run code. The flag is labeled **Runs code**.